**Q: Our volunteer training schedule just changed. I can edit the onboarding guide Claude made and leave the other files alone, right?**

Review the related files as well, because the volunteer program documents Claude creates reference each other. As Claude Academy's volunteer management use case explains, the onboarding guide mentions roles from the role descriptions document, the communication templates use language from the volunteer handbook, and the tracking system aligns with the defined roles. Whenever one document changes, check the related materials to keep them aligned. Claude can make the edit itself when policies change. An example request is: "update the training timeline in the onboarding guide to reflect the new 6-week schedule".